**Telling a passed check from a missing one**

A CAD model with no reported problems might have been verified and found clean, or might never have been examined. A manifest needs to distinguish the two, since a missing verification and a confirmed one are different facts. Anthropic's Claude for Manufacturing plugin sets out that principle in a shared file, `absent-is-not-zero.md`. Its design-space-explore skill applies it to the parametric check, the test of whether parameters drive geometry: whenever that step executes, whatever it finds, `parametric_check.ran` is set to `true`.